**Decision guide: when and how to use `/build-dashboard`**

`/build-dashboard` is a command in the data plugin of Anthropic's knowledge-work-plugins repository. Three questions settle most requests.

**Does the dashboard need to be real-time?** If so, consider connecting to a BI tool instead, as the skill itself suggests, because its dashboards are point-in-time snapshots. If a snapshot is enough, the command fits: the result is a fully self-contained HTML file, and sending the file is all it takes to share it with anyone.

**Where is the data?** The skill's three example requests each use a different kind of data source.

When the data is in a table:

```
/build-dashboard Monthly sales dashboard with revenue trend, top products, and regional breakdown. Data is in the orders table.
```

When the data can be pasted as CSV:

```
/build-dashboard Here's our support ticket data [pastes CSV]. Build a dashboard showing volume by priority, response time trends, and resolution rates.
```

When the goal is a template and sample data will do:

```
/build-dashboard Create a template executive dashboard for a SaaS company showing MRR, churn, new customers, and NPS. Use sample data.
```

**Should it look different?** A request can ask for "dark mode" or "presentation mode" to get different styling. It can also name a specific color scheme to match a brand.